The Claude Console gives API organizations two tools for managing Claude Code spend: the organization's spend limit and workspaces. Workspace spend limits can be set in the Console, and cost and usage reporting can be viewed there as well. On this setup, usage is billed per token to the organization.